When Claude Desktop seems to ignore a Cowork monitoring content setting (Team and Enterprise plans), its version may be too old. Below 1.26832.0, it disregards the organization's **Content capture** checkboxes for sessions running on the user's computer. Below 1.22209.3, it disregards the device key for cloud sessions, and below 1.15962.0 it does so for sessions on the user's computer. That device key, which lists the content OpenTelemetry events carry, is `otlpContentCapture`.